**Q: I annotated all my org analytics helpers as returning `SyncPageCursor`, since I thought every analytics call in the Anthropic Python SDK did. Is that annotation wrong for some?**

Yes, for six of them. The usage and cost methods under the beta `client.beta.organization.analytics` namespace return a different page class, `SyncReportPageCursor`. Those six are the `list` methods of `usage`, `cost`, `usage_report`, `user_usage_report`, `cost_report` and `user_cost_report`.

Your annotation is right for the other eight: `summaries`, `users`, `projects`, `apps.chat.projects`, `connectors`, `plugins`, `skills` and `artifacts` all return `SyncPageCursor`. A quick test is the resource name. If it contains "usage" or "cost", the return type is `SyncReportPageCursor`, even for plain `usage` and `cost`, which lack "report" in their names.